Moving a Claude Tag Bundle credential from one kind of authentication to another, such as from `basic` to `bearer`, takes two requests: a delete, followed by adding a new credential. An update can't do it, because the kind is fixed. Even so, whenever an update carries `auth`, that object has to state the existing kind in its `type` field. The Claude Tag API that enforces this is in beta, and only Claude Enterprise organizations have access to it.